**An old, very long session drops out of the list**

For months, Yuki has used one project folder on a remote server for many Claude Code sessions. She now wants a long conversation from the project's start, but `/resume` in her Claude Desktop SSH remote session doesn't offer it. She sees the note `Only recent sessions that ran on Amazon Bedrock are listed.`

A saved session can be missing from that list for any of these reasons:

- The folder has many newer session files.
- The session's file is over 64 MiB.
- The file is too slow to check.
- The file holds another provider's reply.

In each of these cases, the fix is to resume the session in a terminal on the host, where Yuki can run:

```bash
claude --resume
```